**An agent with both a browser and a shell: protecting downloads**

When Claude has a shell or file tool alongside the browser toolset, those other tools must not be able to touch what the browser downloads. A person should choose whether a downloaded file gets executed or brought into the conversation, and nothing of the kind should happen earlier. The place these files land is the download directory, `download_dir` in Python and `downloadDir` in TypeScript (both SDKs offer the toolset in beta). Make it yourself, give it mode `0700`, and mount it `noexec,nosuid,nodev`.